**Sorting Claude Enterprise members into distinct access levels**

An organization may prefer that each member sit at a single level, with all features, most features, or only minimal features. In Claude Enterprise this is built with three custom roles, named for example "Full Access", "Standard Access", and "Restricted Access" respectively. Every member belongs to just one group, which is tied to one of those levels. This way of planning role-based permissions is the tier-based roles pattern.